`access: read-only` in an NVIDIA OpenShell rule means the methods GET, HEAD and OPTIONS on every path. The openshell-policy quickstart in anthropics/claude-quickstarts warns that this does not mean nothing leaves: a query string, a header or a GET body carries data to whoever runs the host, so every host a ceiling allows is a way out. It adds that a WebSocket upgrade ends inspection. Once a server answers 101, OpenShell relays bytes both ways with no further checks, so a host offering one should not be allowed unless you accept that.